A pairing of Claude models can look good in isolation and still lose to a simpler setup. To find out, run your own tasks on the next model down with no partner, and on the same model with its effort lowered; these are the fair baselines. Repeat the exercise for an advisor pairing (an executor model that escalates to a stronger one) whenever a model is released, since a release changes how far apart the models are in capability and in price.